A community center coordinator wonders whether her multilingual volunteers can speak with Claude in their own languages. Claude's voice mode, for spoken conversations, supports these on all plans, on Claude Mobile, Claude Desktop, and the web:

Amharic, Arabic, Belarusian, Bosnian, Bulgarian, Cantonese, Catalan, Chinese (Mandarin), Croatian, Czech, Danish, Dutch, Egyptian Arabic, English, Estonian, Finnish, French, German, Greek, Hebrew, Hindi, Hungarian, Indonesian, Italian, Japanese, Kannada, Korean, Latvian, Macedonian, Malay, Marathi, Norwegian, Persian, Polish, Portuguese, Romanian, Russian, Serbian, Slovak, Slovenian, Spanish, Swahili, Swedish, Tagalog, Tamil, Telugu, Thai, Turkish, Ukrainian, and Urdu.

Her Tagalog, Amharic, and Ukrainian speakers are therefore covered, even on Free accounts. She should tell them that every language other than English is in beta.